**Estimating costs for a Claude app. How is the reasoning billed: input, output, or only the part I display?**

Budget for it as output tokens, all of it. On the Claude API, thinking is the reasoning Claude does before answering, and you pay for the full amount whether or not any of it is visible in the response. A thinking block with empty text still represents billed reasoning, and setting `"display": "summarized"` in the `thinking` field neither raises nor lowers the cost.

An estimate based only on the length of the visible answer will therefore leave out the thinking. If routine requests turn out too expensive, lower effort, the setting that controls how readily and how deeply Claude thinks.